A new research associate inherits a shared drive of raw exports with names like "run3_final". He cannot always tell which machine produced which file, and he assumes he must sort them all out and find a parser for each before any conversion can begin.

With Claude's Instrument Data to Allotrope skill (`instrument-data-to-allotrope`), the instrument type is auto-detected. When applicable, the skill parses the file using allotropy, a library authored by Benchling. The condition matters: allotropy is used where it applies, so he should not assume that every file goes through it. He installs the skill from its ZIP file in Claude.ai or Claude Code and asks Claude to convert the raw files. The result is standardized Allotrope Simple Model (ASM) JSON or flattened 2D CSVs.